Anyone looking for a `:master` OAuth scope on a Zoom Rooms background image library endpoint will not find one in the Zoom plugin's granular scopes reference (anthropics/knowledge-work-plugins), because those endpoints are listed solely with scopes ending in `:admin`. Digital Signage is treated differently: for every signage endpoint under Zoom Rooms Content, the reference gives a pair of scopes, one ending in `:admin` and one ending in `:master`.